**Q: In the Zoom plugin's WebSocket example, I assume the meeting lookup reuses the same Basic auth header as the token request. Is that right?**

No. Basic authentication with the client ID and secret is used only for the request to `https://zoom.us/oauth/token`. To retrieve meeting details, the WebSocket example in the Zoom plugin guide "Retrieve Meeting Details and Subscribe to Events" sends a GET request to `https://api.zoom.us/v2/meetings/{meetingId}` with the header `Authorization: Bearer` followed by the access token. In the code below, `getAccessToken()` is the helper that obtains the Server-to-Server OAuth token.

```javascript
async function getMeetingDetails(meetingId) {
  const token = await getAccessToken();

  const response = await axios.get(
    `https://api.zoom.us/v2/meetings/${meetingId}`,
    { headers: { 'Authorization': `Bearer ${token}` } }
  );

  return response.data;
}
```